The Length and Mentions sections of the daily-brief quickstart's example preferences file (anthropics/claude-quickstarts) control how the scheduled agent writes its weekday Slack brief. Each contains one line:

```markdown
## Length

- At most 8 lines. A count is never an item.

## Mentions

- Mention no one. Write names as plain text.
```

Under these settings the brief stops at 8 lines, a count does not qualify as one of its items, and any person it names appears in plain text without a mention.